Librarians at a state archive step away from their desks for long stretches, and Devin, who owns their organization in Claude for Government, wants anyone inactive for two hours to be signed out. The setting for this is **Session idle timeout**, under **Sessions and access** on the **Config** page of the admin portal. It applies to all products and sets how long a member can stay inactive before being signed out. It accepts 15 to 40,320 minutes (28 days), and the default is 720 minutes (12 hours).

Devin's tenant has no value of its own, so the 720-minute default is his ceiling, and 120 minutes is allowed. An organization or group can only shorten the tenant's value, or the default when the tenant has none. He could not lengthen it to two days at the organization level.